**What is the HighQ plugin on the Claude marketplace actually for?**

The HighQ plugin connects Claude to the legal matters your team already manages in HighQ. Its Claude marketplace listing carries the tagline "Securely search your HighQ matter data," and it describes the goal as bringing legal matter context directly into your Claude workflows. If your team keeps its matters in HighQ, the plugin lets Claude search and retrieve that data while you work. It is offered on the marketplace with an "Add to Claude" button.